The `/schedule` command is what a developer needs in order to create a first routine in Claude Code, according to the Code with Claude session on building a proactive agent workflow with Claude Code.

```
/schedule
```

The session's description says attendees will leave "one /schedule command away" from their first routine. It presents routines as the means of turning Claude Code into a proactive teammate that reads a repository and opens a pull request.